**Getting a product or workflow inside Claude**

Suppose a company wants people to work with its product from within Claude, whether they are on claude.ai, in the desktop app, in the mobile app, in Cowork or in Claude Code. Anthropic's answer is a single package that each person adds one time and then uses across all of those places. That package is called a plugin, and building one is how developers integrate with Claude.